**Who owns MTTR and downtime cost visibility**

Downtime is priced against the configured cost-per-hour every time `daily-production-report` runs, and that skill accordingly owns the metric called downtime cost visibility. Mean time to repair, or MTTR, belongs to a different skill, `breakdown-diagnosis`. Both are skills in the Claude for Manufacturing plugin, and these two are the members of its Chain 4. That chain, which measures itself by those two metrics, is the skill named breakdown-to-next-report.